**Q: I turned on tracing in Claude Code, but I see no spans for my hooks. How do I get hook timing?**

Claude Code's OpenTelemetry traces (beta) include the `claude_code.hook` span only when detailed beta tracing is active. That requires both `ENABLE_BETA_TRACING_DETAILED=1` and `BETA_TRACING_ENDPOINT`, set in your shell, user settings or managed settings; project and local settings ignore them. The pair also changes where your logs and traces go. Interactive CLI sessions need your organization allowlisted, while Agent SDK and non-interactive `-p` sessions don't.

The span carries `hook_event` (the event type, such as `PreToolUse`), `hook_name` (the full name, such as `PreToolUse:Write`), `num_hooks` (matching hook commands executed) and `duration_ms` (wall-clock duration of all matching hooks). Use this mode for debugging only, not in production, because its export volume is high.